A hobbyist astronomer wrote a Model Context Protocol (MCP) server that reports which planets are visible tonight. Friends keep asking to use it, and so far he has been emailing them the code with setup instructions, because his server only works on the computer where the client runs.

That restriction comes from his transport, the channel that carries messages between MCP client and server. The standard I/O transport requires both to be on the same machine. To share one running copy, he can switch to the streamable HTTP transport, which lets clients reach a remotely hosted server over HTTP and makes possible a public MCP server that anyone can access.

The move has a cost to watch for. Some streamable HTTP configuration settings, namely `stateless_http` and `json_response`, can significantly limit what the server does once they are enabled.